**When I split a job up for an AI, what counts as a proper "step"?**

In Claude Academy's AI Fluency for Scientists (beta) course, a step has three parts: inputs, a process and outputs. A well-formed step does one thing, and you can check it on its own. The steps also connect, because the output of one is exactly the input that a later step needs. Take the course's example of a data-cleaning step. Its input is the raw measurements, its process subtracts background readings and removes failed samples, and its outputs are a clean table and the removed samples. The clean table then becomes the input of the statistics step.